Agent Skills, such as the Anthropic-provided `pptx` skill for presentations, need a code execution tool in the same Messages API request. In the Anthropic Go SDK, `OfCodeExecutionTool20260521` in `Tools` is one way to supply it. Files that a skill generates get no special treatment: take the `FileID` values from the code execution result blocks and pass each one to `client.Files.Download`.

```go
Container: anthropic.MessageCreateParamsContainerUnion{
    OfContainers: &anthropic.ContainerParams{Skills: skills},
},
Tools: []anthropic.ToolUnionParam{
    {OfCodeExecutionTool20260521: &anthropic.CodeExecutionTool20260521Param{}},
},
```